"No verdict" is a campaign status in the diagnostics reference of the ad-manager skill, part of Anthropic's Small Business plugin. It applies when there is no conversion tracking or when the data is below the minimum volume. The reference calls it a real status and says to use it, because "It is far better than a confident judgment on nothing." In the worked example for Okonkwo Mechanical, the Brand Awareness campaign gets No verdict because it has no conversion event and was never set up to be measured.